Engineers at a mobile game studio use Claude Code to refactor their matchmaking service. Their lead wants to know whether the studio's no-storage agreement for the Claude API also reaches these coding sessions.

It does when Claude Code runs with API keys from a Commercial organization, meaning an organization under Anthropic's Commercial Terms of Service, as distinct from a consumer Claude account. The agreement is legacy zero data retention (Legacy ZDR), under which Anthropic does not store prompts or responses at rest after the API response is returned, except to comply with law or combat misuse. The engineers should therefore use keys from the Commercial organization that has ZDR enabled.

One category is carved out. If metrics logging is enabled in Claude Code, productivity data such as usage statistics is exempt from Legacy ZDR and may be retained.